**Q: I switch on the stop reason in my Ruby code, and a reviewer asked why I don't handle `model_context_window_exceeded`. I've never seen it. Is it real?**

It is real. Version 1.58.0 of the Anthropic Ruby SDK, released on 2026-07-23, added `model_context_window_exceeded` as a new stop reason. A stop reason is the value that reports why a response ended.

If you wrote your branching logic against version 1.57.0 (2026-07-22) or something earlier, the SDK had not yet added this value, which explains why you missed it. Upgrade to 1.58.0 or later and add a branch for `model_context_window_exceeded`. It was the only feature listed for that release.